# Lab notebook: two rounds on a recipe-extraction app

*An illustrative log from a `/claude-api hillclimb` session on a Claude-powered app that extracts ingredients from recipes. Each round yields a variant stored under `vN/`. Train cases are read while iterating, test cases measure the result, and reps are repeated runs of a case.*

**v3.** Train dipped and test improved. With so few reps, that split is treated as noise, and the change stays only if a second run reproduces it. It did, so v3 is kept.

**v4.** The primary score is level with v3. A tie goes to the later round, which puts v4 ahead for now. Its interval is wide, so extra reps were appended to v4's `results.jsonl` and to the baseline's, keeping the comparison even. Rebuilding the report picked up the new rows; no additional round directory was created.

**Side investigation.** A throwaway script counted ingredients that were missing their units. By that count v3 is the better variant, which reverses the pick. A scratch number that changes the choice cannot back a recommendation yet, so the work paused for these steps:

1. The unit check went into the runner's grader, putting it on every row.
2. It was declared under `metrics` in `_state.json`.
3. All existing variants were re-graded in place, making them directly comparable.
4. The report and the status table were rebuilt.

**Recommendation.** It was written only after step 4. The rule is that a metric shaping the decision must be on the rows, in the status table and in the report beforehand. The user can now confirm the case for v3 from `report.html`, `narrative.md` and the `vN/` files, with no need for the chat history.